**Will I need to rewrite our request format and tool handling to go from Claude Opus 5.5 to Claude Fable 5.2? Maybe force tool choice now?**

The format stays. Both models use the same Messages API and the same tool use patterns, so the core edit is the ID:

```python
model = "claude-opus-5-5"  # Before
model = "claude-fable-5-2"  # After
```

Forced tool choice isn't an option: it returns a 400 error on Claude Opus 5.5 and on Claude Fable 5.2. Both models also always think adaptively, deciding when and how much to think, so those parts of your requests carry over. Differences remain elsewhere, including data retention, prefix checks, pricing, and default effort, so check those before moving traffic.